**Troubleshooting: the exchange returns 401 after a Google Cloud rule was tightened**

*Symptom.* A GKE workload uses Workload Identity Federation (WIF) to swap its Google identity token for a Claude API access token at `POST /v1/oauth/token`. After pins were added to the Anthropic federation rule, the exchange fails with `401` `authentication_error` and the message `Authentication failed`.

*First step.* The response is opaque, so look up the deny reason on the authentication history page in the Claude Console. Then decode the token from inside the workload:

```bash
curl -sS -H "Metadata-Flavor: Google" \
  "http://metadata.google.internal/computeMetadata/v1/instance/service-accounts/default/identity?audience=https://api.anthropic.com&format=full" \
 | jq -rR 'split(".")[1] | gsub("-";"+") | gsub("_";"/") | @base64d | fromjson'
```

*Compare each pin with the token.*

- **Email.** A rule with `claims.email` beside `claims.sub` accepts a token only when the numeric ID and the readable address both agree. A missing `email` claim is the most common cause on the Google side, and `format=full` supplies it.
- **Audience.** The rule's `audience` must equal the string sent to the metadata server, such as `https://api.anthropic.com`. A token issued for a different consumer is refused on purpose, so correct the mismatch and keep the pin.
- **Project.** On GKE, a `condition` like `claims.google.compute_engine.project_id == "my-project"` confines the rule to one project's nodes. It is meant for `format=full` tokens, so check the request format and the project ID.

*A fix to avoid.* Loosening the subject check to a `subject_prefix` with a trailing `*` opens a serious hole. Such a rule matches arbitrary service accounts across all Google Cloud projects, and each of them could get a federated Anthropic token.